The YTD snapshot is the second section of the quarterly estimated tax summary in tax-season-organizer, a skill in Anthropic's Small Business plugin. YTD means year to date. In bold lines, the snapshot shows YTD net profit with its date range, the estimated annual net profit annualized from that YTD figure, and the business type, such as sole proprietor or S-corp. The skill tells Claude to flag the business type as assumed, not confirmed.